An insurer's billing program is written in COBOL, and the operations lead trusts every figure it produces. His problem is the language and platform. He would like the same results from code written in Java.

In Anthropic's September 2026 guide "How to prepare for AI-driven code modernization projects," this is a transform modernization: a cross-stack rewrite that keeps behavior fixed, with COBOL to Java as the guide's own example. It is the type to choose when the stack is the problem to resolve and the behavior is trusted. Defining the target (the end state the modernized code must reach) starts with everything that an uplift, or same-stack version bump, needs, which is a runtime version and package set. On top of that, a transform's target names the language, the frameworks and the architectural conventions that the new code must follow.